**Q: After the eligibility confirmation for Claude Opus 5.6 with zero data retention, is anything left to sign?**

That depends on how you use the model. Two kinds of organization share this rule under Legacy ZDR (legacy zero data retention): those with an Anthropic account team and those using Claude through a cloud provider. Once your Anthropic account team confirms eligibility:

- **Internal use:** no additional terms with Anthropic.
- **Non-promptable offerings:** no additional terms with Anthropic.
- **Promptable offerings:** accept the Platform Zero Data Retention terms first, unless terms you've already signed cover Claude Opus 5.6.

If you run a platform that offers Claude to your own customers, the platform case takes priority and its rules on the terms apply.